Translators at a mobile app studio use a Claude agent that splits string checks by locale, and one run crashes because the job list arrived as a single string. Anthropic's orchestration mode example for the Claude API (Python, model `claude-opus-5-6`) guards its Workflow tool, which hands subtasks to parallel subagents, with a normalizer. It takes `subtasks` as an array, as an array JSON-encoded in one string, or as newline-separated text.

```python
def normalize_subtasks(raw) -> list[str]:
    if isinstance(raw, str):
        try:
            raw = json.loads(raw)
        except json.JSONDecodeError:
            raw = raw.splitlines() if "\n" in raw else [raw]
    if not isinstance(raw, list):
        return []
    return [task.strip() for task in raw if isinstance(task, str) and task.strip()]
```

A string is parsed as JSON first. If parsing fails, it is split into lines, or wrapped as one item when it has no newline. Anything that still isn't a list becomes `[]`. Blank entries and non-strings are discarded, and the survivors are stripped.